### Nil checks on optional response data

**Question.** `if res.Age != nil` gives me a type error. How are you supposed to handle optional response properties with the Anthropic Go SDK?

**Answer.** Ask the metadata instead. Response fields in this SDK are ordinary value types, with no pointers or wrappers, so an `int` like `Age` (an illustrative field) can't be nil. Each response struct has a special `JSON` field with metadata about every property:

```go
if res.JSON.Age.Valid() {
	fmt.Println(res.Age)
}
```

`.Valid()` is true only when three conditions hold: the property was present, it wasn't `null`, and it was unmarshaled successfully. If any of them fails, `.Valid()` is false and `res.Age` contains its zero value, `0`.